**Planning on dynamic registration? Check the form's client choice**

An Owner or Primary Owner in Claude Enterprise, the people who add connectors for MCP servers behind an MCP tunnel, may intend to use dynamic client registration and find **Your own OAuth client** selected on the form instead. Those two options are the ones to use when the connector itself stores the OAuth URLs. The form makes that selection when the Owner enables the setting responsible for storing them, **Tunnel OAuth configuration**.